After upgrading self-hosted Claude Managed Agents on Docker Compose, you have two Compose directories, one from the old archive and one from the new. They are not independent deployments: both act on one stack. A command issued in the old directory can therefore destroy the data that the new release is using. The command that does so is `docker compose down -v`, whose `-v` option deletes your database no matter which of the two directories you are in.